A technical writer keeps approving the same request whenever Claude Code needs to read files in his docs folder. He has already added some hooks, the commands that run automatically on session events, and wonders whether approvals are configured somewhere separate.

They are configured in the same place. The settings files that hold Claude Code hooks also accept granular permissions for Claude's actions, at the project level (`.claude/settings.json`), the user level (`~/.claude/settings.json`) or the local level (`.claude/settings.local.json`).

In one of those files he can explicitly allow Claude to read all files in a directory, so that he no longer has to approve each read. Permissions can also restrict Claude: the same settings can block any modification of sensitive files.